**Answering a run's tool calls while the session is still running**

One thread of a workflow run can be waiting on your client while others keep working, which can leave a Claude Managed Agents session (beta) `running`. A client that holds its answers for `session.status_idle` leaves that thread waiting, so respond the moment the request appears on the primary stream. The reply references the event's `id`, sent as `custom_tool_use_id` in a custom tool result or as `tool_use_id` in a confirmation, as in this Python call. To see which thread asked, read the event's `session_thread_id`.

```python
client.beta.sessions.events.send(
    session_id,
    events=[
        {
            "type": "user.tool_confirmation",
            "tool_use_id": event.id,
            "result": "allow",
        },
    ],
)
```